Tomás, a new account executive, has just installed the Claude extension in Chrome and wants it to record today's customer calls. He wonders whether he has to do anything first, since he was signed out of Salesforce over the weekend.

One step comes before the prompt: he must log into both Google Calendar and Salesforce in Chrome. Claude in Chrome, available on all paid plans, moves between the two sites using his existing browser sessions, so both logins are required context for the task. Once he is signed in to each, Claude can read his meetings, look up the attendees as contacts and create activity records. Tomás signs back into Salesforce, checks that his calendar is open under his account, and then asks Claude to log the day's calls.